Want only the member-owned plugins created during one month? In the Claude Enterprise Plugins API, set `owner_type` to `user`, add an RFC 3339 lower bound (`created_at[gte]` or `created_at[gt]`) and an upper bound (`created_at[lte]` or `created_at[lt]`). Filters are joined with AND, and `marketplace_id` or `owner_user_id` can tighten the query further. Switching `owner_type` to `organization` selects the organization's own plugins. Left unfiltered, `GET /v1/organizations/plugins` includes both organization marketplaces and personal ones, with the most recently created plugin at the top.